A blockchain data plugin that spans 60+ networks and six protocols can also include tools that belong to no single protocol. In the Claude marketplace listing for the Pocket Network Foundation's free plugin, two tools fit that description, `list_chains` and `get_chain_info`, and their names carry no prefix such as `evm_` or `solana_`. The plugin that lists this pair is BlockchainQuery.